Two changes are queued for a wine importer's sourcing agent: a new system prompt this week, and a move from one `multiagent` type to the other next month. The developer wonders which stored delegation settings survive each one.

In Claude Managed Agents (beta), the `multiagent` block holds an agent's settings for handing work to other agents, and `agents.update()` treats it according to what is sent:

- **Left out:** the whole stored block is kept. The prompt change can omit `multiagent` safely.
- **Different type:** the whole block is replaced, and nothing is merged. The migration has to include every setting the agent should have afterwards.
- **`multiagent_20261001` sent to an agent that already has it:** the update is merged level by level.

Existing sessions copied the dynamic workflows setting at creation, so neither update alters it for them.